Homebrew's `anthropics/tap/ant` and the script at `https://platform.claude.com/install/ant.sh` are two routes to the same program on macOS: `ant`, the command-line tool for the Claude API. Either command below installs it on a Mac.

```bash
brew install anthropics/tap/ant
```

```bash
curl -fsSL https://platform.claude.com/install/ant.sh | sh
```

They differ in reach. The Homebrew option is listed for macOS, while the curl script works on macOS, Linux and Windows Subsystem for Linux (WSL).